**A setup script cannot validate an agent-identity credential directly**

A provisioning script for Claude Managed Agents might create each vault credential and then pass it to a validation call. That pattern fails for credentials that give an agent its own identity on an MCP server. These are `wag` credentials, part of the workload authorization grants beta, and they fall outside what the validation endpoint for OAuth credentials supports. Creation itself makes no contact with the server either, so the script needs to start a session and trigger a real tool call to test them.